An answer that corrects a common misunderstanding, or that carries nuance easy to get wrong, is worth recording in a support team's knowledge base for future use. So is one that took significant effort to compile, one assembled from multiple sources, or one responding to a question that has been asked before or probably will be again. These criteria form the "When to Document" list in the `/customer-research` skill, part of the customer-support plugin in Anthropic's knowledge-work-plugins repository.